**`calls` guards the tool-handling branch**

`calls` is a boolean saying whether a response contains any `tool_use` block. The main loop of Anthropic's Python orchestration mode example for the Claude API (`claude-opus-5-6`) combines it with the stop reason:

```python
if response.stop_reason == "pause_turn":
    continue
calls = any(block.type == "tool_use" for block in response.content)
if response.stop_reason not in ("tool_use", "max_tokens") or not calls:
    text = "".join(
        block.text for block in response.content if block.type == "text"
    )
    return text
```

Tool handling is reached only with a `tool_use` or `max_tokens` stop and at least one call. `pause_turn` is tested earlier and repeats the request, the assistant content having been appended. `MAX_MAIN_TURNS` limits the iterations.